**Avoiding conflicts with the next codegen push**

To keep clear of conflicts with the next push of generated code, contributors to the Anthropic SDK for TypeScript leave generator-only files out of their commits. The repository's CLAUDE.md names `.stats.yml` and `scripts/mock-spec.json.gz` as examples. The same risk is why it says to avoid editing the workflows the generator writes under `.github/workflows`. Documentation is partly generator output too: that covers `REVIEW.md` and every part of CLAUDE.md other than "This repository's own rules."